To keep accept-or-reject control over each change that Claude makes to a Word document, the edits need to arrive as revisions. They can then be examined in the review pane that Word already provides, where the user looks over each one before accepting or rejecting it. Claude for Word, the add-in available on Pro, Max, Team, and Enterprise plans, delivers edits this way once the user enters tracked changes mode.